**Worked example: ranking API spend by model, tier and speed**

A finance analyst wants to know which combinations of model, service tier and inference mode cost the most in September 2026 across the Messages API and the Message Batches API. The tool is the Claude API's beta endpoint Get Cost By Dimension, called with an Admin API key or a `read:analytics` key by an organization without HIPAA readiness enabled. The query is wrapped for reading.

```http
GET /v1/organizations/analytics/cost
  ?starting_at=2026-09-01T00:00:00Z
  &ending_at=2026-10-01T00:00:00Z
  &products[]=messages_api
  &products[]=message_batches_api
  &group_by[]=model
  &group_by[]=service_tier
  &group_by[]=speed
  &order_by=list_amount
anthropic-beta: analytics-usage-cost-2026-08-24
```

The two `products[]` entries replace the default of every product. They leave out the other twelve surfaces: `chat`, `chat_cowork_unified`, `claude_code`, `claude_console`, `claude_design`, `claude_in_chrome`, `claude_meetings`, `claude_tag`, `cowork`, `managed_agents_api`, `office_agent` and `science`.

No `models[]` filter is present, so all models are included, and `group_by[]=model` separates them. The tier dimension splits each model further, and the speed dimension separates fast from standard inference.

Rows are ranked by `list_amount`, the pre-discount price. Because `order` is absent, its default `desc` places the largest first. Removing `order_by` would rank by `amount` instead; `time` is the third accepted value.

To narrow a follow-up, the analyst adds `speeds[]=fast` (the alternative is `standard`) or a `service_tiers[]` entry chosen from `batch`, `flex`, `flex_discount`, `priority`, `priority_on_demand` and `standard`.

Every combination with cost is returned, spread across pages. The analyst takes the opaque `next_page` string from each response and sends it as the `page` query parameter to get the following rows.